**Sharing customized /start and /update skills**

Customized versions of `/start` and `/update`, the morning briefing and evening wrap skills from the Productivity plugin for Claude Cowork, carry the user's channel list, priority rules and tone. They can be shared with teammates. Once shared, anyone on the team starts and ends the day with the same one-page rhythm, and nobody has to ask "what did I miss" in standup.